**Message thread helper: finishing a streamed turn**

The SDK message thread helper, available in releases such as Python `anthropic` 2.2.0 and TypeScript `@anthropic-ai/sdk` 1.2.0 or later, can stream a turn of a conversation. It works on a message thread, the beta Claude Messages API feature in which the server keeps the conversation for a short time. A streamed turn leaves one duty to the calling code: read the stream to its end or close it. Either action frees the thread for the next turn.